`"allow"` and `"deny"` are the two permissions on a `BetaManagedAgentsAgentCustomToolUseEvent` that need no approval step in a C# client of Claude Managed Agents (beta). With `"allow"`, the client executes the tool right away through its own `Run` helper. With `"deny"`, it sends nothing, since the server answers a denied call. `"ask"` goes to your approval logic. Any other value should raise an error and leave the tool unexecuted.

```csharp
string? permission = e.EvaluatedPermission?.Raw();
if (permission == "allow") await Run(call);
else if (permission == "ask") { /* approve, store, confirm */ }
else if (permission != "deny")
    throw new InvalidOperationException($"Not running {call.ID}: its permission is '{permission}'");
```